Aisha's script fires a request to lift the pause on a Claude agent that summarizes support tickets, then prints "done" no matter what came back. After one silent failure, she wants the script to look at the reply before it reports success.

Her request goes to Unpause Deployment, the beta Claude API endpoint `POST /v1/deployments/{deployment_id}/unpause` for Managed Agents. It returns a `BetaManagedAgentsDeployment` object, which describes the deployment: a configured instance of an agent with its environment, credentials, initial events and optional schedule. In Anthropic's example 200 response, the unpaused deployment includes these values (other fields omitted):

```json
{
  "paused_reason": null,
  "status": "active",
  "type": "deployment"
}
```

Aisha changes the script to check for HTTP 200, parse the JSON body, and print `status` and `paused_reason`. An `active` status and a null `paused_reason` match the example of a successful unpause.